**Q: Which events can a Claude Code plugin hook into? Full list, please.**

Anthropic's plugin-dev plugin includes a skill called plugin-structure, and it lists nine available hook events for Claude Code plugins:

- PreToolUse
- PostToolUse
- Stop
- SubagentStop
- SessionStart
- SessionEnd
- UserPromptSubmit
- PreCompact
- Notification

A hook is a JSON-configured event handler that executes automatically in response to a Claude Code event. The event name serves as a key in the hook configuration, which is stored in `hooks/hooks.json` or inline in `plugin.json`. The skill's own example configuration uses `PreToolUse` as its key.